A first-year university debater opened his new practice tool the moment Claude finished building it. In round one he met an argument he had never heard, froze, and typed something he regretted.

The fix is a change of order. When preparing for a debate with Claude, it is better to ask for the research before the practice tool instead of jumping straight in. Claude researches the strongest opposition to a position and writes it up as a research brief, and it also builds the interactive simulator in which the person defends that position. He can have the brief come first by saying: "Show me the research brief first, then create the simulator." That sequence gives him time to understand the strongest opposing arguments before he starts defending his own.